A team that wants to control access with IAM, authenticate with AWS, and be billed through AWS Marketplace can do so while still calling the API that Anthropic itself operates. Because those calls reach Anthropic's API directly, the team gets the models and API features of the Claude API, with releases arriving on the schedule that the Claude API follows. The offering that provides this arrangement is named Claude Platform on AWS, and it is one of the providers that Claude Code can be pointed at.